**Keeping course history when you have two Skilljar logins**

Someone with both a regular and a partner Skilljar login has one deadline to meet. In early December the old course site, anthropic.skilljar.com, shuts down, and nothing on it moves over by itself. To keep that history, the learner imports it into Claude Academy using a Claude account with the same email address as that login, before the closing date. The partner login on anthropic-partners.skilljar.com needs no such rescue, since the closure doesn't touch it. It doesn't migrate on its own either, and combining the two logins isn't possible.